A ski resort operator's export bot opens a support draft on every 503, and the developer wants a rule that files only the ones worth sending.

For the Compliance API's local session endpoints (sessions that run on users' machines), the test is recurrence across runs. Any of the four `overloaded_error` conditions qualifies: index unavailable, captured content unavailable, retention overrides not evaluated, or session tags unreadable. Contact your Anthropic representative and include the `request-id` response header, which means that the bot should save that header on each failure.

One case has an extra condition. If the recurring "Captured content" 503 is for an organization with a customer-managed encryption key, check the key in your key management service first, and escalate only if the error continues while the key is usable. For a service-wide incident, check status.anthropic.com.